**Can I run the tunnel sign-in test from my phone at the airport?**

*Traveling, but I promised to confirm OAuth for our tunneled MCP server today (Claude Enterprise). Claude makes all the calls anyway, so my location shouldn't matter, right?*

It can matter, because Claude is only one of two callers. Claude contacts the metadata, the token endpoint, and any dynamic client registration endpoint. Your browser contacts the authorization endpoint, which is the sign-in URL, such as `https://sso.example.corp/authorize`.

If that URL is public, a device outside the office can load it. If it lives on your corporate network, the test device has to be on that network, so wait or hand the test to a colleague whose device is. Moving the sign-in URL onto the tunnel isn't a workaround: a tunnel hostname accepts connections only from Claude, so browsers can't load it.